Hive inspections from a beekeeping cooperative arrive as terse jottings, and a Python script should turn each one into a readable log entry. The script runs with AWS credentials, and its author is about to write request-signing code by hand.

The Python SDK already includes a client for Claude Platform on AWS, Anthropic's service delivered through AWS infrastructure with SigV4-signed requests. It is installed with the `aws` extra:

```bash
pip install -U "anthropic[aws]"
```

The class is `AnthropicAWS`. Constructed without arguments, it takes the region from `AWS_REGION` and the Claude workspace ID from `ANTHROPIC_AWS_WORKSPACE_ID`. Both are required, and there is no fallback value for either.

```python
from anthropic import AnthropicAWS

client = AnthropicAWS()
client.messages.create(
    model="claude-opus-5-6",
    max_tokens=1024,
    messages=[{"role": "user", "content": "Rewrite: hive 4, queen seen, low stores"}],
)
```

The model ID is the bare first-party string, without an `anthropic.` prefix.